Translating a 200-page manual is slow, whereas a glossary lookup returns right away. A translation agency's assistant gets both requests in one Claude response, and the developer knows that results for a turn should travel together. Does every piece of output from the long job have to fit in that one message?

No. Async tools, an optional Claude API feature for slow custom tools, let a running call produce more than one `tool_result` block. When they are combined with parallel tool calls (several `tool_use` blocks in one turn), the single-user-message rule binds only the first `tool_result` block of each call. The glossary result and the translation call's first block therefore share the next user message. Further blocks from the translation, which is still running, go in later messages. Splitting those first blocks across separate user messages would still be incorrect formatting.